**Which rate card applies to these tokens?**

The token totals for one pass of an eval are ready, and they have to be turned into money. Find out first who serves the Claude-powered app. A team on Vertex pays Vertex rates, a team on Bedrock pays Bedrock rates, and first-party rates describe neither. Next, separate cached reads from base input, since cached reads are the cheaper of the two. The figures to multiply by are the per-token prices of the user's own provider.